The Common Room plugin's Contact Signals guide sets two inactivity thresholds among its relationship signals. No activity in 30+ days is read as a cooling relationship, for which a gentle check-in is appropriate. No activity in 90+ days is read as a dormant contact, who may need re-engagement from a different angle. The guide is a reference file in the contact-research skill of the partner-built plugin in Anthropic's knowledge-work-plugins repository.